While porting a Python parser to TypeScript, a contractor named Dele spots two functions that could be merged and a loop that will run slowly. He wonders whether to tidy up as he goes.

Under the run1-toml Translation Rulebook in anthropics/code-migration-kit-with-claude-code, written for migrating toml 0.10.2 from Python to TypeScript, he would leave both alone. The rulebook requires a structure-preserving translation and states it bluntly: "You are translating, not improving." One `.py` file becomes one `.ts` file, with the same function and class boundaries and the same control flow, so the two functions stay separate. As for the slow loop, the first pass optimizes for behavioral fidelity, not performance. A translation known to be slow gets the marker `PERF(port):`, and the translator moves on without optimizing it.